A father learns that his daughter will read aloud to an AI tutor at school. He wants to know where the information from her sessions ends up and whether it could be used to train some company's chatbot.

For Amira, the reading tutor from Amira Learning, the company's Chief AI Scientist, Ran Liu, addressed this in Anthropic's customer case study. Liu said Amira operates on private, secure AI systems. In Liu's words, "The data students generate stays within our secure infrastructure and is not accessible by external AI providers. When a student uses Amira, their data is never shared with or used to train any public AI models or third-party foundation models."

These are Amira's own statements about its practices. Liu emphasized how critical this is when developing technology for young students. Amira uses Claude to power its comprehension features.